**Project plan: four milestones to a working computer use integration**

A team that handles `computer_toolset_20260801` calls itself has four things to deliver. (The Python and TypeScript SDKs also offer a computer toolset class, in beta.) Claude Opus 5.5 on the Claude API accepts only this toolset version, while Claude Opus 4.7, Claude Opus 4.6, Claude Sonnet 4.6 and Claude Opus 4.5 use `computer_20251124` with a beta header.

**Milestone 1: a computing environment.** Claude needs a display to interact with. Either start a virtual one or attach to an existing one; Xvfb, the X Virtual Framebuffer, or similar technology is typical.

**Milestone 2: action handlers.** Write a function for each action type and a dispatcher keyed on the member name, which is the name of the individual tool such as `type`. In Python:

```python
def capture_screenshot():
    # png_base64 is the captured screen, encoded by your own code
    return [{"type": "image",
             "source": {"type": "base64", "media_type": "image/png", "data": png_base64}}]

def handle_computer_action(name, tool_input):
    match name:
        case "screenshot":
            return capture_screenshot()
        case "left_click":
            return click(tool_input.get("coordinate"))
        case "type":
            return type_text(tool_input["text"])
    raise ValueError(f"Unknown or unimplemented member: {name}")
```

`click` and `type_text` are further handlers that the team writes. `screenshot` differs from them in its return value: it hands back a list with an image block, not a string, and that list becomes the `tool_result` content. The closing `ValueError` covers members that have no handler yet.

**Milestone 3: tool call processing.** Extract the calls from Claude's response and run them through the dispatcher.

**Milestone 4: the agent loop.** Wrap milestones 2 and 3 in a loop that sends results back to Claude.